# How to leave a Claude Code session while an MCP task is running

An MCP task (Claude Code v2.1.304 or later) is a long job that a Model Context Protocol server runs on its own side. Before you clear or quit, decide whether the job should continue.

**1. If you no longer want the job, stop it.** Run `/tasks`, select the task and press `x`, or tell Claude to stop it. Claude Code gives up following the task for good and sends the server a cancellation request, but the server may complete the work anyway. When the server is disconnected, open `/mcp` and reconnect it before stopping, because the request needs a connection to go out.

**2. If you only want a different conversation, keep Claude Code open.** After `/clear`, `/branch`, or a `/resume` into another session that isn't running in the background, the result is delivered to the conversation you are now in, provided Claude Code is still open. Once you have exited, use `claude --resume` on the session where the task began.

**3. If you are quitting, check the server type.**

- *Remote server:* exiting without backgrounding the session leaves the task running. Either stop it in `/tasks` beforehand or resume that same session later.
- *stdio server:* its process ends when Claude Code exits. Wait for the task to finish or stop it in `/tasks` before quitting. The exception is a server whose own documentation says that tasks continue after it stops.